`run_conversation_loop()` starts the memory-enabled code review session in the Claude Cookbook's Python memory notebook. The call passes the `Anthropic` SDK client, the model (`claude-sonnet-4-6` by default), the user messages containing the code to review, and the `MemoryToolHandler` instance that handles Claude's memory tool on the client side. It also sets a short system prompt, `max_tokens=2048`, `max_turns=5` and `verbose=True`.

```python
response = run_conversation_loop(
    client=client,
    model=MODEL,
    messages=messages,
    memory_handler=memory,
    system="You are a code reviewer.",
    max_tokens=2048,
    max_turns=5,
    verbose=True,
)
```